**Q: Only four subagents are actively working in my long-lived Claude Managed Agents session. How could I be anywhere near a thread limit?**

The limit counts more than active threads. A Claude Managed Agents (beta) session allows at most 25 child threads at a time, and an idle child holds its place until you archive it. With 4 threads running and 21 finished but unarchived, all 25 places are taken.

Archive idle children to free places. In Python, where `client` is your SDK client:

```python
archived = client.beta.sessions.threads.archive(thread.id, session_id=session.id)
```

Three kinds of thread never count toward the 25: the primary thread (the session-level one), advisor consultation threads, and the threads of a workflow run.